`workflow_run.phase_started` and `workflow_run.phase_ended` mark a workflow run's movement through its phases in Claude Managed Agents (beta). They are sent on the session's stream when the agent has dynamic workflows turned on. The first says that the run entered a phase, and includes `workflow_run_id` and `workflow_run_phase_id`. The second says that the run left a phase, and includes both of those fields along with `phase_started_id`. That extra field is `phaseStartedId` in the Java SDK, `phaseStartedID` in PHP and `PhaseStartedID` in C# and Go.